**`session.status_idle` handling and other stop reasons**

The `session.status_idle` handler in the Python async tools tutorial client for Claude Managed Agents (beta) makes one exception: `requires_action`, which means a tool call waits on you. For every other stop reason, it prints the reason and breaks out of the event loop.

```python
case "session.status_idle":
    if event.stop_reason.type != "requires_action":
        print(f"Session idle: {event.stop_reason.type}")
        break
```

As a result, the last line can name something other than `end_turn`. The Managed Agents documentation on how a thread goes idle after a stop explains that case.